# Shift handoff: two Docker Compose MCP tunnel installs with a wrong ID

Priya is handing Marco two Claude Enterprise MCP tunnel installs. Each has a first host and hosts added from it, and each first host's `.env` has the corrected `TUNNEL_ID`. Neither is a research preview tunnel, which would need release 3.0.0 or later.

**Marco:** Install A uses the server certificate we supplied, and its domain checks passed. Can the added hosts wait?

**Priya:** They shouldn't. An added host with the wrong value still takes calls, and it fails them. Correct `.env` on each, and store a connect token there because the ID is new.

**Marco:** Then I apply the change everywhere together?

**Priya:** One host at a time, on each host whose `.env` or token changed. On Kubernetes you would apply it in the cluster instead.

**Marco:** The setup component issued install B's certificate, and we have a setup token for the correct tunnel.

**Priya:** Remove the stored domain on the first host with `sudo rm data/tunnel-domain`. Immediately run this from the deployment directory and paste the token:

```bash
(
  printf 'Setup token: '; read -rs API_TOKEN; echo
  export API_TOKEN
  docker compose run --rm -T -e API_TOKEN setup </dev/null
)
```

**Marco:** Will we lose the certificate authority that's in `data/`?

**Priya:** No. Setup writes its CA and the proxy's server certificate to that directory, and it keeps a CA it finds there. Look for `init completed successfully` at the end of the log.

**Marco:** And B's added hosts?

**Priya:** Apply the change on the first host before touching them. Next, correct their `.env` files and store connect tokens for the new ID. Last, copy the new certificate to them, which applies the change.